**Pressing `Esc` in Claude Code**

`Esc` stops Claude immediately in Claude Code. The tool call that is running gets canceled, and Claude waits for your next instruction. There is one exception to the waiting: if you have messages queued, Claude Code sends them next. Pressing `Esc` is one of two ways to redirect Claude without starting over. The other is typing a correction and pressing `Enter`, which doesn't stop Claude.